Tomás writes backend code in Claude Code on his laptop and has been pulling monitoring data into his sessions through the Dynatrace MCP Server plugin from the Claude marketplace. Then he notices a warning that the package is deprecated and no longer maintained, and he asks what he is supposed to switch to.

The plugin's listing answers according to how the server is used. Tomás's case counts as local development, a category for which the listing gives VS Code, Cursor, Claude Code and IntelliJ as examples. People working that way are told to migrate to Dynatrace-for-AI + dtctl, which is found at https://github.com/Dynatrace/dynatrace-for-ai/.

A colleague of his who works in IntelliJ gets the same direction. The other replacement, the Dynatrace Remote MCP Server, is recommended for agent-to-agent use cases instead.